# How to triage one member's failed MCP auto-connect

Follow these steps when a member cannot reach an MCP server through enterprise managed authorization (auto-connect) and you can read the Claude Compliance API.

1. **Fetch the exchanges.** Call GET `/v1/compliance/activities` with `activity_types[]` set to `mcp_server_managed_auth_token_exchanged`, and find the member's activity with `outcome` "failure".

2. **Sort by `error_type`.** The authorization server is named in "authorization_server_rejected" and "authorization_server_unavailable". Identity-provider and SSO cases are "identity_provider_rejected", "sso_session_invalid" and "sso_connection_unsupported". Refusals that came before any exchange attempt are "connector_scope_not_granted" and "identity_assertion_refused".

3. **Interpret `error_subtype` in light of that type.** When available, it is the OAuth error code from the authorization server (for example "invalid_grant"), the identity provider's error code, or a reason code for a refused assertion.

4. **For "identity_assertion_refused", look up the reason.** No identity assertion could be issued for this user and server, for example because membership was unconfirmed or the authorization server is not the one an administrator confirmed. It is reported on failed renewals of existing access and, for some reasons, on first connection. With Claude-issued auth, where Claude issues the assertion, three codes point to the user:
   - "not_org_member": membership in the organization could not be confirmed.
   - "email_missing": the account has no email address.
   - "email_unsupported": the email address contains a non-ASCII character.

5. **Check for "connector_on_tunnel".** This reason points to the server's URL, where managed authorization is not available, for example because an MCP tunnel fronts the server. It is the one reason code that can also appear with IdP-managed auth, where the organization's identity provider issues the assertion.

6. **Fall back on unknown values.** Both error fields may gain values over time, so treat an unfamiliar one as a generic failure.